"Goal change:" is the opening of the sentence that the plan judge of `/math-proof:siege`, in Claude Code's math-proof plugin, includes in its reply when it replaces the goal, raises it or comes back to an earlier one. The goal is the claim that the run is trying to settle. If ledger.py gives a WAVE or CONCLUDE verdict for that plan, the skill instructs Claude to quote the sentence to the user and record the same line in state.md. The quote travels in the same message as the next tool call, because a message of text alone would end the turn.